Four headers and a small JSON body store the settings a Claude Managed Agents agent needs to call an MCP server under its own identity. Send `anthropic-version: 2026-10-21`, `anthropic-beta: managed-agents-2026-04-01`, `content-type: application/json` and `Authorization: Bearer $(ant auth print-credentials --access-token)`; another supported credential may stand in for that CLI sign-in token.

```json
{
  "display_name": "Tickets",
  "auth": {
    "type": "wag",
    "mcp_server_url": "https://mcp.example.com/mcp",
    "scope": "tickets:read"
  }
}
```

POST it with cURL to `https://api.anthropic.com/v1/vaults/<vault_id>/credentials`, and the vault gains a `wag` credential for workload authorization grants, a by-request Claude API beta.